**Q: How is the `skills/` directory in claude-cookbooks laid out? I mainly want to know where custom skills and generated files go.**

In Anthropic's Claude Skills Cookbook, custom skills belong in `custom_skills/` and generated files go in `outputs/`. The project structure shows three subfolders under `custom_skills/`: `financial_analyzer/`, `brand_guidelines/` and `report_generator/`. Alongside those two directories, `notebooks/` holds the three Jupyter notebooks, `sample_data/` holds the financial datasets, and `docs/` holds documentation. At the top level of `skills/` you will also find `requirements.txt`, which lists the Python dependencies, `.env.example`, which is the environment template, and the `README.md`. All of this is in the anthropics/claude-cookbooks repository on GitHub.